Once subagents fold into one agent, the main prompt owns the voice and instructions about other agents leave along with those agents. The 2026-10-09 plan for the support-desk example in anthropics/single-agent-loop-kit applies this to specific lines. The router loses its specialist list and "You MUST NEVER answer a customer question yourself." Account loses "ACCOUNT AGENT.", returns loses the Remy persona, and three prompts lose their "You are the X specialist" openers. `PLAN.md` lists these under "Persona and tone to drop" and "Instructions about other agents".